Comparing positions on liability caps across the last five vendor matters means opening several matter folders. In the AI Governance plugin (ai-governance-legal) of Anthropic's claude-for-legal repository, the matter-workspace skill attaches two conditions to that kind of reading: the practice-level setting must allow it, and the user must ask for it explicitly. If no cross-matter view has been requested, a skill loads the active matter alone, whether or not the setting is enabled. The setting is the `Cross-matter context:` flag, and the value that allows such reading is `on`.